Claude has four treasury tasks in Anthropic's guide "The AI investment firm". It explains day-over-day margin moves, compares financing terms across brokers, tracks balances across banks, brokers, and wallets, and drafts the daily cash note. The guide lists these in its back-office use case "Tracking margin and cash, and supporting regulatory filings", one of the main use cases for fund finance and treasury.